**Q: What decides whether a given Claude API feature shows up in the Swift package for Apple's Foundation Models? The list of what works seems arbitrary.**

There is a single rule behind it. Claude for Foundation Models, Anthropic's beta Swift package, plugs Claude into Apple's Foundation Models framework by conforming to the framework's `LanguageModel` protocol. A Messages API capability reaches your app only if Apple's provider protocol can express it. Streaming, guided generation and tool calling fit that protocol, so they work through `LanguageModelSession`. Anything Apple's protocol has no way to represent, such as stop sequences or token counting, is unavailable through the package. The package is not a general-purpose Messages API client; Anthropic's Client SDKs give direct Messages API access in other languages.